# Code review: a Python refusal retry with server tools

This handler uses the Anthropic Python SDK and the fallback credit beta of the Messages API. Fallback credit is a refusal token that discounts a retry on another model. Here `response` is a refusal from `claude-opus-5-5`, produced by a request that used server tools.

```python
details = response.stop_details
retry = client.beta.messages.create(
    model="claude-opus-4-8",
    max_tokens=1024,
    cache_control={"type": "ephemeral"},
    messages=messages[-1:],
    fallback_credit_token=details.fallback_credit_token,
    betas=["fallback-credit-2026-07-01"],
)
```

**The retry differs from the original.** Slicing `messages` drops earlier turns, and the original tools are missing. Redemption requires an exact repeat of the refused request's prompt, tools and thinking blocks.

**The partial answer is discarded.** Once server tools have run and `fallback_has_prefill_claim` is `true`, the token is good only for a continuation. Starting over also risks executing those tools a second time and paying for them again. Append the refused content as one final assistant message, without unanswered tool calls or trailing whitespace:

```python
if details.fallback_has_prefill_claim:
    blocks = [block for block in response.content if block.type != "tool_use"]
    if blocks and blocks[-1].type == "text":
        blocks[-1] = blocks[-1].model_copy(update={"text": blocks[-1].text.rstrip()})
    messages = [*messages, {"role": "assistant", "content": blocks}]
```

**A bad token leaves the user without a reply.** With the plain string form, a failing token produces a 400 error, and nothing here handles it. Either catch that error or pass an object, so that the API answers at the normal price when the token fails:

```python
token = details.fallback_credit_token
fallback_credit_token = {"token": token, "mode": "best_effort"}
```

Some refusals have no token, so build this object only when `token` is present.